**Limits on `mcp_servers`**

The `mcp_servers` array of a Claude Managed Agents (beta) agent holds up to 20 entries, each declaring one Model Context Protocol (MCP) server. Server names have to be unique within the array, so two entries on the same agent cannot both be named `github`. The limit of 20 counts servers declared on one agent.